Last Friday's swap of signing keys for a ferry operator's timetable tools stalled before the second machine was updated. Today the check on the main machine prints one value, and the developer takes it for the whole picture.

On a Claude Enterprise MCP tunnel, the command that prints the certificate authority (CA) fingerprint can miss an old CA that the proxy is still using. The developer adds the old fingerprint from their records to the in-use list when a CA replacement failed or isn't finished, or a CA was lost, and some proxy might still serve the old server certificate. A proxy on an added host counts.

The stalled swap matches, so the old fingerprint goes on the list, and an Owner leaves that CA unrevoked. Without a record, the developer revokes nothing and contacts their Anthropic account team. Research preview tunnels follow this from release 3.0.0.